The prefix check is the test that Claude models with preserved thinking, such as Claude Fable 5.1, run on thinking blocks sent back to them: each block is compared with the conversation that produced it. A summary written by a developer's own code makes that check fail for thinking in the turns kept after the summary, because the summary has replaced the messages the thinking came after. The check accepts the swap when the Claude API wrote the summary, so the way to preserve that thinking is to use compaction (beta, header `compact-2026-09-04`).